When an MCP (Model Context Protocol) server fails to connect in Claude Code, begin by looking at its status and matching the symptom. From a shell, `claude mcp list` reports it. If you're already in a session, you can see the status, and also reconnect the server or authenticate to it, without exiting. The panel for that opens with this command:

```text
/mcp
```